**Claude Code in the Academy's API course: covered or not?**

Covered. The Claude Academy course "Building with the Claude API" includes a module titled "Anthropic apps - Claude Code and computer use". It lists four lessons: an opening one called "Anthropic apps", then "Claude Code setup", "Claude Code in action" and "Enhancements with MCP servers". MCP stands for Model Context Protocol, which the course teaches in the module immediately before this one. Unlike most modules in the course, the Anthropic apps module has no quiz listed, and "Agents and workflows" follows it directly.